Suppose a shell script calls the Claude API with `curl`, using the access token from the `ant` CLI's `ant auth login`, and the team now wants to run that script in a continuous integration (CI) pipeline. The authentication should change with the move. For Claude API requests made in CI, the option to use in place of the login credentials is Workload Identity Federation.